Before a Monday forecast call, a regional sales director needs to know which customers are in poor shape, when their contracts come up again, and whether they are using the product. He would rather ask a question than build a report. The Gainsight (CS) listing in the Claude marketplace addresses this case. According to that listing, connecting Claude to Gainsight CS lets a user query three kinds of information in natural language: customer health scores, renewal timelines and product usage. Natural language means he types an ordinary sentence into Claude, such as a request for the health score and renewal timeline of a particular account. The listing describes the connection as direct and the Gainsight CS data behind it as real-time.